A music teacher switches from her laptop camera to an overhead camera aimed at the piano keys, and the custom Zoom layout her nephew built no longer fits the picture. He asks how his app can notice such a change.

The Zoom Apps SDK fires the `onMyMediaChange` event when the user's video changes. The Layers API reference in the Zoom plugin's zoom-apps-sdk skill (anthropics/knowledge-work-plugins) names three triggers: a camera switch, the "Original ratio" toggle and the "HD" toggle. The event returns the dimensions of the source video in device pixels, in `event.media.video.width` and `event.media.video.height`, so the app can redraw its layout if needed.

He includes `'onMyMediaChange'` in the capabilities passed to `zoomSdk.config()` and listens for it:

```javascript
zoomSdk.addEventListener('onMyMediaChange', (event) => {
  // event.media.video.width / height — device pixels of source video
  // Redraw your layout if needed
});
```